Two Claude models given the same request, with nothing said about how much work to do, may run at different levels, because each model has its own default for that setting. A developer moving an application from one model to another could therefore change the level without intending to. The remedy on the Claude API is to state effort explicitly, effort being the setting for how many tokens the model spends.